# Decision guide: when legal research comes back thin in an AI impact assessment

This guide follows the `aia-generation` skill of the `ai-governance-legal` plugin in Anthropic's claude-for-legal repository. The skill researches risk tiers and triggers for each regulatory regime through a configured legal research tool, which may be Westlaw, EUR-Lex, regulator sites or a firm platform.

**Did the query return few or no results for a regime's risk tiers or triggers?** Then the "no silent supplement" rule applies. Claude is told to report what it found and stop. It must not fill the gap from web search or from model knowledge without asking first.

**What does the user see?** The skill supplies the wording, which opens: "The search returned [N] results from [tool]. Coverage appears thin for [regime / topic]." Four options follow:

1. Broaden the search query.
2. Try a different research tool.
3. Search the web. Results are tagged `[web search — verify]` and should be checked against the issuing authority before anyone relies on them.
4. Flag the point as unverified and stop.

**Who chooses whether weaker sources are acceptable?** A lawyer decides whether to accept lower-confidence sources.

**How does the origin of a citation show in the finished assessment?** Every citation carries a source tag. Anything a tool retrieved keeps `[Westlaw]`, `[EUR-Lex]`, `[regulator site]` or the MCP tool name. Web results remain `[web search — verify]`, and citations the user supplied remain `[user provided]`. Citations from model knowledge are sorted into `[settled]`, `[verify]` or `[verify-pinpoint]` in place of a single "verify" tag.

**May the tags be removed or merged?** No. The skill says never to strip or collapse them, since the tiering surfaces the real verification work and "a reader who verifies everything verifies nothing."